**Q: Years of habit tell me Claude refuses harmless requests unless I write the opening of its reply myself. With that option gone on Claude 4.6 and later, do I need some elaborate workaround?**

You should not need one. Writing the opening of the reply is prefill, a partial assistant message that Claude continues from, and developers did use it to steer around unnecessary refusals. Claude 4.6 and later models and Claude Mythos Preview reject a prefill on the last assistant turn with a 400 error, but Claude is now much better at refusing appropriately, so the habit is out of date for these models. Drop the prefill and state your request clearly in the `user` message. Clear prompting there should be sufficient.